The fhir-developer-skill, Anthropic's FHIR API guide in the anthropics/healthcare repository, gives Encounter.status the values `planned | arrived | triaged | in-progress | onleave | finished | cancelled | entered-in-error | unknown`. It also lists four common codes for Encounter.class. `AMB` (display "ambulatory") is for outpatient visits, `IMP` ("inpatient encounter") for hospital admissions, `EMER` ("emergency") for the emergency department, and `VR` ("virtual") for telehealth.